**Why Opus 5.6 answers without Fable 5.1's reasoning**

A conversation moved from Claude Fable 5.1 to Claude Opus 5.6 proceeds without the earlier thinking blocks, although Opus 5.6 does read blocks from Claude Fable 5.2. The same loss happens on Claude Opus 5.5, Sonnet 5.6, Sonnet 5.5, and Haiku 5.5, and for blocks from Claude Mythos 5.1, Fable 5, and Mythos 5. Among models with preserved thinking, the destinations that keep this reasoning are Fable 5.2, Mythos 5.2, Fable 5.1, and Mythos 5.1.